**Most reliable way to keep my page out of Claude's web search answers?**

Take it off your site. Removing the content is the best way for a site owner to ensure that it won't appear in Claude outputs when Claude searches the web. The method applies to all content types, so it works for a written page as well as for an image or a video. Anthropic lists other options for blocking content from Claude web search, such as password protection and the noindex robots meta tag, but removal is the one it calls best for making sure the content doesn't show up.